A podcast fact-checking service wants its deepest possible checks before an episode ships. The developer has postponed the work, assuming that a coordinator of many helper agents needs early access to some unlisted top tier and a special header.

Neither is needed for the effort setting. Anthropic's orchestration mode example, a session-level switch that fans work out to parallel subagents, runs its Claude API requests at an ordinary documented effort value. The documented levels are the full set, with nothing hidden above them. The Python version picks its value in a constant:

```python
MODEL = "claude-opus-5-6"
EFFORT = "xhigh"
```

Effort is set at the top level of each request, a placement that requires no beta header. The rest of the mode comes from the orchestration tool's description and from mid-conversation system messages, on models and platforms that support them.